**A file path that triggers a security prompt**

An IT administrator at a research lab keeps approved builds of helper tools in a nonstandard directory and points everyone's coding assistant at them centrally. Researchers who use API keys then ask why a simple path change needs their consent.

The paths are more than text. In Claude Code, the sandbox binary settings `sandbox.bwrapPath`, `sandbox.socatPath` and `sandbox.ripgrep` each point at an executable, and Claude Code runs that executable. When they arrive through server-managed settings, the central configuration available to Claude for Teams and Claude for Enterprise, they need the user's approval in sessions where Claude Code asks for it. Such sessions include interactive ones that fetch settings with an API key, `CLAUDE_CODE_OAUTH_TOKEN` or a Claude apps gateway sign-in.

The administrator should tell researchers to expect the dialog, since rejecting it makes Claude Code exit.